**Why the first setup takes minutes**

A data engineer with years of installed toolchains turns on sandbox access to his Windows profile. The setup has been running for several minutes, and a second sandbox session he tries to open will not start. He wonders whether every later update will be as slow.

The delay is expected in the Anthropic Sandbox Runtime's Windows alpha. The first run of the profile read grant, which makes listed profile directories readable to sandboxed commands, sets an entry on every file under the granted directories and on the excluded ones. On a large profile that takes minutes, and no other session of his can start while it runs.

Later runs do less work. A refresh, such as running `srt-win profile grant` again, reads one access list per recorded path and writes only what changed.